If a Claude API reply holds several content blocks, a simple Python chat wrapper may keep just one: the first block of text. Later text blocks and blocks of other types, such as `thinking`, stay out of the stored history. A reply with no text block at all is recorded as an empty string. This is how the user-defined `ConversationManager` class for the Anthropic Python SDK builds each assistant turn, using `next()` with a default.

```python
response = self.client.messages.create(...)
assistant_message = next(
    (b.text for b in response.content if b.type == "text"), ""
)
```